**Why runs appear on open pull requests after a policy change**

Merging an edit to your Claude Approvals policy file, for instance one that takes it out of observe mode, leads Approvals to evaluate some open pull requests on its own, and each of them can get a classifier run. That is one of several triggers. The others are opening a pull request as ready for review, marking it ready, reopening it, retargeting it, pushing a change to the diff, and rerunning the Claude Approvals check. Team and Enterprise organizations have this feature in public beta.